**`BetaEligibilityList` in the Claude API**

`BetaEligibilityList` is the Claude API object that represents one version of an eligibility list. The version consists of the organizations that Anthropic has determined meet the definition in one of its policies, so Anthropic makes the determination and a single policy supplies the definition. The beta Get Eligibility List endpoint returns this object, and only platforms approved by Anthropic for this can call that endpoint.